**I assumed the Claude Tag targets listing shows every single place a Bundle is attached. We know ours is attached somewhere that isn't in the response. Is the API dropping data?**

Probably not, because the listing is limited by design. The beta List Bundle Targets endpoint of the Claude API, `GET /v1/organizations/claude_tag/bundles/{bundle_id}/targets`, covers only Slack channels and Slack workspaces that your organization owns. A Bundle Target is the record of an attachment to one of those. When a Bundle is attached to anything else, no Bundle Target exists for that attachment, and the endpoint has nothing to return for it. Check whether your organization owns the missing channel or workspace, and confirm you read every page, since results come 20 at a time by default.